**There are changed files under `.claude/` in the checkout, yet the Stop hook on our self-hosted runner never asked Claude to commit them. Bug?**

That is intended. In Claude Code self-hosted environments (public beta on Team and Enterprise plans), the reference `Stop` hook script, which prompts Claude to commit and push when it finishes responding, looks for staged, unstaged or untracked changes with this command, where `$d` holds `$CLAUDE_PROJECT_DIR`:

```sh
git -C "$d" status --porcelain --ignore-submodules=dirty -- . ':(exclude).claude/'
```

The final pathspec leaves out `.claude/` entirely. Settings seeded by the operator live there, and so does runtime state that the CLI writes, such as the scheduler lock, worktrees and routine state. Neither counts as work for Claude to push. Uncommitted files inside a submodule don't trigger a prompt either.